**`builtinToolPolicy` and argument-scoped rules in Claude Desktop**

`builtinToolPolicy`, a Claude Desktop managed configuration key, changed in v1.37937.0 (2026-08-25). Besides bare tool names, its keys could now be argument-scoped Claude Code permission rules, which pair a tool with an argument pattern, such as `Bash(curl *)` or `Edit(**/*.env)`. `WebSearch` and `WebFetch` were exceptions that took the bare name only. A key that is not a usable rule is dropped with a configuration error. Deploy argument-scoped entries only after the whole fleet has reached v1.37937.0: an older build treats an argument-scoped `ask` entry as an unknown tool and drops it, so the tool runs without a prompt.